**`output_config.task_budget.remaining` with on-demand compaction**

`output_config.task_budget.remaining` is the `remaining` value of a task budget in the Claude Messages API. It must be left out in two situations involving on-demand compaction, the beta (header `compact-2026-09-04`) that summarizes a conversation into a signed `compaction` block. One is the request that sends the `compaction` parameter, shown below. The other is any request that carries the returned block. Sending `remaining` in either case returns a 400 error.

```json
{
  "compaction": {"type": "summarize"}
}
```